At an engineering firm on Claude Enterprise, most staff can build their own skills and plugins, but one analyst sees no such options. The administrator has confirmed that the organization-wide switch is on, and the analyst holds two custom roles.

The roles are the likely gap. On Enterprise, a member with custom roles also needs the **Create skills** capability in at least one of them to create skills or add plugins of their own. The administrator goes to **Organization settings > Roles**, opens one of the analyst's roles, and sets **Create skills** on its **Capabilities** tab. One role having it is enough.

The reverse does not work: a role can't grant a capability that is off for the organization. If **User-created skills** (or **Members can create plugins**) were off in **Policy**, enabling **Create skills** on a role would not give it back.